**Q: One of the quotes I uploaded has our labor rate on it. How does the Claude for Manufacturing onboarding skill handle that number?**

The `onboarding` skill tells Claude to handle a file-sourced rate the way Step 10 does. It goes into the internal rates section of the approval draft, shown once, with the file name as its source, as in the skill's example "labor rate 71.00/hr, from Q-2026-0412 quote.xlsx". It is written as confirmed only on a yes, together with the name of the person who said yes. The rate is never restated anywhere else. Even the setup summary's line for that file omits the value and says only "supplied commercial rates (see the approval draft)".